A reporter who covers philanthropy is writing about AI companies and charities. She wants to know whether Anthropic's new offering for nonprofits is a one-time release, and what reason the company gives for serving this sector.

On October 26, 2026, Anthropic described the Claude for Nonprofits plugin as the first of several releases that it would continue to build with nonprofit organizations. It invited nonprofits to say what would help their teams most and whether they wanted to work more closely with Anthropic to shape upcoming releases. As for its reason, Anthropic pointed to its corporate form. It said that, as a public benefit corporation, it has a responsibility to make sure its products are "accessible and useful to organizations working on the world's hardest problems." The reporter should attribute both the plan and the rationale to Anthropic.